The income statement template in the `financial-statements` skill of Anthropic's finance plugin follows a set order from top to bottom. It starts with product, service and other revenue, summed to total revenue. Cost of revenue comes next, then gross profit. Operating expenses follow and sum to total operating expenses, which leads to operating income (loss). After that come other income (expense), income before taxes and income tax expense. The last main line is net income (loss).